A bike-repair coaching chat walks riders through fixes over many turns. Its developer suspects that the cached instructions are not always reused, and his first idea is to switch on troubleshooting only for the turn that looks wrong.

Cache diagnostics in the Claude Go SDK do not work that way: `Diagnostics` must be sent on every turn of the conversation. The value differs by position. The first turn has no earlier response, so `PreviousMessageID` is an explicit null. Each later turn passes the ID of the previous response, called `previous` here:

```go
// first turn
Diagnostics: anthropic.DiagnosticsParam{PreviousMessageID: param.Null[string]()},

// later turns
Diagnostics: anthropic.DiagnosticsParam{PreviousMessageID: anthropic.String(previous.ID)},
```

`param` is the package `github.com/anthropics/anthropic-sdk-go/v2/packages/param`. An empty `anthropic.DiagnosticsParam{}` is no substitute on the first turn, because it sends nothing.